An internal knowledge-base assistant written in Go converts messages with `mcp.ToMessage` before sending them to the Claude API. A few of its inputs carry a role that is neither `user` nor `assistant`. The conversion used to accept them, and after the upgrade to Go SDK v2 it returns an error.

The stricter behavior is part of v2. In v1, `mcp.ToMessage` took whatever role it was given and copied it into the resulting message. Version 2 accepts `user` and `assistant`, and for any other role it returns an `*mcp.UnsupportedValueError`.

The developer should handle that error where the conversion is called, then decide what such an input ought to become: it can be skipped, or its role corrected to `user` or `assistant` before conversion. Inputs that already use one of those two roles do not trigger this role error.